Everyday traffic on Claude Platform on AWS, such as sending messages, running batches, looking up models, and working with files, skills or user profiles, is data-plane activity. So are calls to the Claude Managed Agents routes `/v1/agents` and `/v1/sessions`. CloudTrail labels these Data events. Organization-scoped control-plane work gets the other label: requests to `/v1/organizations/workspaces`, `/v1/organizations/external_keys`, `/v1/organizations/telemetry_destinations` and the routes under `/v1/compliance/` are classified as Management events, whether they read or write.